**Questions and answers: system prompt or user turn in a Claude role prompt?**

*Where does the role itself belong?*

It belongs in the system prompt. Defining Claude's role and personality there gives a chatbot built on the Claude API a strong foundation for consistent responses.

*What does such a system prompt look like?*

Anthropic's enterprise chatbot example, AcmeBot, names the assistant, lists its duties and sets its tone:

```text
You are AcmeBot, the enterprise-grade AI assistant for AcmeTechCo. Your role:
    - Analyze technical documents (TDDs, PRDs, RFCs)
    - Provide actionable insights for engineering, product, and ops teams
    - Maintain a professional, concise tone
```

*What is left for the user turn?*

In the AcmeBot example, the user turn carries three things in a fixed order. The end user's question comes first, enclosed in XML tags. The rules for interaction follow it, and guidelines for specific scenarios come last. The turn begins like this:

```text
Here is the user query for you to respond to:
<user_query>
{{USER_QUERY}}
</user_query>

Your rules for interaction are:
    - Always reference AcmeTechCo standards or industry best practices
    - If unsure, ask for clarification before proceeding
    - Never disclose confidential AcmeTechCo information.
```

*What is `{{USER_QUERY}}`?*

It is the placeholder for the end user's question, and it sits between the `<user_query>` and `</user_query>` tags.

*What do the three rules cover?*

One says what answers rest on: AcmeTechCo standards or industry best practices, to be referenced every time. Another handles uncertainty by having AcmeBot ask for clarification before it proceeds. The third is a prohibition on disclosing confidential AcmeTechCo information.

*Does the user turn describe AcmeBot's duties again?*

It does not. The user turn mentions the name only when it introduces the scenario guidelines, with "As AcmeBot, you should handle situations along these guidelines:". The duties and the tone appear in the system prompt alone.